Informatica Data Exploration, the Claude marketplace plugin that wraps Informatica's CLAIRE data-exploration agent as an MCP (Model Context Protocol) server, provides four tools. Their names are `data_explore`, `get_skill_execution_updates`, `master_data_explore` and `request_upload_url`. The server covers data exploration and MDM (master data management) entity discovery in IDMC.